**Is there a way to keep an eye on Claude Code from my phone? I also have an iPad, if that matters.**

Yes. The Claude app for iOS and Android acts as a client for Claude Code sessions, so you can start tasks, watch their progress, and steer them from your phone. Three kinds of work are within reach: cloud sessions, projects (which also live in the cloud), and a session running on your own computer, which the app connects to through a feature called Remote Control. You don't need to hunt for a separate tablet edition, because an iPad takes the same iOS app that an iPhone does.